**Post-mortem: a caching change whose savings could not be confirmed**

*Background.* In this illustrative case, a team added prompt caching to a support bot built on the Claude API. They planned to confirm the gain with the Usage and Cost Analytics API, which shows the real cache hit rate (`cache_read_input_tokens` against uncached input), the batch-tier share, the input/output balance, and how spend concentrates by model, key and workspace.

*What happened.* The hit rate hardly moved after the release, and the report listed models that the bot's code never calls.

*Cause.* These reports span the whole organization, Claude Code and Console use included. The bot also shared its API key with a document pipeline, so the two workloads were blended and no change could be attributed to either. Nobody had checked that the measured footprint matched the audited code, meaning the same models and a believable order of magnitude.

*First attempt at a fix.* The team added `products[]=messages_api` to both `GET /v1/organizations/analytics/usage` and `GET /v1/organizations/analytics/cost`. The filter, whose values are `messages_api`, `message_batches_api` and `managed_agents_api`, retains only rows attributed to the chosen products. Rows with another product or with no product drop out, so the team compared the filtered total with an unfiltered one. The pipeline also used the Messages API, and its traffic remained.

*Resolution.* Both endpoints accept `api_key_ids[]` and `workspace_ids[]`, which isolate a project only if projects are already separated that way. The bot received its own key, and later reads were narrowed to it with `api_key_ids[]`.

*Action item.* Each project gets its own key or workspace before its spend is measured.